**Continuous audio playback in a production voice assistant**

Continuous audio playback is one of the challenges that the Claude Cookbook lists for a production voice assistant built with Claude and ElevenLabs. It means that audio chunks play seamlessly, with no gaps or crackling. Basic streaming of Claude's text and of the synthesized speech does not settle it; the developer has to add careful buffer management and pre-buffering strategies.